A bakery owner, Yusuf, starts work before dawn and glances at an orders widget that Claude for iOS made for his iPhone Home Screen. Some mornings the count looks more than an hour old, and he wonders whether the widget is faulty.

The timing comes from the operating system: iOS decides when a custom Claude widget loads new data. For a widget that Yusuf looks at often, he can expect new data every 15 to 60 minutes. It may take longer at certain times of day, for example at night, which fits what he sees at four in the morning.

He therefore reads the figure as a recent snapshot that may lag behind incoming orders. Custom widgets are in beta on the Pro, Max, and Ultra plans.